A developer at a small marketing agency drafts taglines with a Ruby script that lets Claude call a few tools. She wants to read the first reply, nudge the tone if it sounds timid, and then collect everything else in one batch. Her current code fetches messages one by one in a hand-written loop.

The beta auto-looping tool runner in the Anthropic Ruby SDK, which runs Claude's tool calls and continues the conversation, has a method for this: `#run_until_finished`. It lets the conversation finish and returns all messages at once, and it can follow manual steps:

```ruby
first_msg = runner.next_message
runner.feed_messages({role: :user, content: "Be more confident"}) if needed
all_messages = runner.run_until_finished
```

`#next_message` gets a single message, `#feed_messages` adds her own message to the conversation, and `needed` stands for her check on the first reply.